An events technician building a branded talk-show layout for Zoom finds that his backdrop picture covers the speakers' faces. He needs to know how the pieces are stacked.

In the Zoom Apps SDK Layers API, stacking order is set by the `zIndex` value on each draw call, and higher values render on top. Participants, images and webviews all share one z-index space and can overlap, so a backdrop with a higher value than a speaker covers that speaker. The Layers API reference in the Zoom plugin's zoom-apps-sdk skill (anthropics/knowledge-work-plugins) lays out three tiers: background images at zIndex 0 on the bottom, participant videos at zIndex 1, and WebViews and interactive overlays at zIndex 2 or higher on top.

Because `drawImage` defaults to a `zIndex` of `1`, he sets the backdrop's value explicitly:

```javascript
await zoomSdk.drawImage({ imageData, x: 0, y: 0, zIndex: 0 });
```